A quality engineer opens a report with reassuring inspection figures, and she wonders how recent they are. Her plant's inspection data arrives as a file from a scheduled job.

The shared file `absent-is-not-zero.md` in Anthropic's Claude for Manufacturing plugin shows how a skill should report a stale export, meaning a scheduled file that has stopped refreshing. Its made-up example reads:

> "The inspection export last refreshed on 14 August, nineteen days ago. Every quality figure below is as of that date. Worth checking whether that scheduled job is still running."

The pattern gives the last refresh date and its age in days, ties the figures to that date, and suggests checking the scheduled job. The aim is that the reader knows exactly how much to trust the numbers.